An investor relations manager sees her company's "gain so far this year" in a report and gets a slightly different number when she starts from the first trading day of January. She wants to know which starting point was used.

The earnings-preview-beta report template, in the S&P Global partner-built plugin of anthropics/financial-services, measures year-to-date (YTD) return from the December 31 close. Its Stock Performance appendix row gives the formula:

```
(Current $XXX.XX - Dec 31 Close $XXX.XX) / Dec 31 Close $XXX.XX = X.X%
```

The row is labeled "S&P Capital IQ (calculated from daily prices)", and both the current price and the Dec 31 close link to their own appendix entries. To reproduce the figure, she subtracts the Dec 31 close from the current price and divides by that same close. The value is displayed with a sign, as [+/-X.X%].